Finding out which components in a folder lack tests does not require naming each file to Claude Code. A developer can write `@src/components/` in the prompt and ask which components are missing tests, pointing Claude at the whole directory. The same syntax targets one file when the problem is narrower, as in asking Claude to figure out why the test in `@tests/scheduler.test.ts` is flaky. This technique is called @-mentioning, and both files and directories are valid targets.